The URL printed by `ant beta:sessions connect <session-id> --web`, which serves the Console's viewer for a Claude Managed Agents session from the local `ant` CLI, works once and only within two minutes. After it has been opened, reloading that same tab is fine. Opening the viewer anywhere else requires running the command again.